**Q: Does ppc-audience-segmentation upload my audience lists?**

No. The `ppc-audience-segmentation` skill does its planning without uploading lists. It is part of PPC & Paid Media Skills - Automations.app, a plugin that Automations.app offers in the Claude marketplace. The listing describes the skill's job in one line: "Plan compliant prospecting, retargeting, exclusions, and audience tests without uploading lists." That gives four things the skill plans, namely prospecting, retargeting, exclusions and audience tests. The word "compliant" is how the Automations.app listing characterizes the planning.